Claude Code is the product Anthropic puts forward for modernizing legacy government technology, with COBOL backlogs as its example. In Anthropic's description, Claude Code reads legacy systems, documents logic that was never recorded, writes tests, and moves modules to modern languages. The agency's engineers keep control by setting the architecture and signing off on every merge. Anthropic says the use case is best for agencies running decades-old benefit, tax, and case systems.